**LSP tool errors in Claude Code**

The LSP tool in Claude Code gives Claude code intelligence from a running language server. When Claude Code can't start the language server for a file, each LSP call on that file returns an error result. The server's configuration comes from the code intelligence plugin for the language, while the server binary is something you install yourself.